**The `/gateway` path in Claude for Government**

Administrators who search the Claude Desktop app for Claude for Government's administration screens won't find them there, because administering happens in the browser. The address to open is the agency's own Claude for Government address with `/gateway` added to the end. That address leads to the Claude for Government admin portal, which administrators set up themselves after the move from Claude for Government Web.